**Worked example: a podcast season with the Descript plugin for Claude**

Suppose a host has a folder of raw, audio-only interview episodes and has added the Descript plugin to Claude. With this plugin, the user describes the edit they want, and cleaning up a podcast episode is one of the example requests in Descript's Claude marketplace listing. Each step below uses a component as that listing describes it.

1. **Finish one episode.** The host asks for a finished episode from the first raw file. This is the job of edit-podcast-recording, which takes out filler words, retakes, and pre-show chatter and puts in the host's own intro, outro, or music. Had the show been recorded on video, it would also get speaker cuts.

2. **Clean up the whole folder.** To run one edit over many recordings, the plugin includes batch-edit-recordings. It tests the edit on the first recording before running the rest, and it reports links.

3. **Make promotional excerpts.** The host says "clip this episode", the sort of request that create-clips is meant for. It selects the best moments of a long podcast, interview, or livestream. Because this show is audio-only, the output is audiograms; its other outputs are captioned TikToks, Reels, and YouTube Shorts.

4. **Decide where the work goes next.** The listing gives three options after editing: publish the video, export captions or a timeline for another editor, or open the project in the Descript editor to finish by hand. A host who wants to adjust one cut personally would take the third.